# Questions and answers: what reaches Anthropic from a self-hosted Agent Proxy

**Does a self-hosted Agent Proxy keep a Claude Code session's work inside my network?**
The proxy runs in your network, but what Claude reads and writes in a session reaches Anthropic, such as in the session's transcript. This is true with the proxy and without it.

**Do the proxy's checks include request bodies?**
Today they don't. A check is the description of a request that the proxy sends before forwarding it, and it includes no request or response body. Bodies go directly between the proxy and the host, except in GitHub traffic that the proxy relays to Anthropic.

**What happens when a session requests an Anthropic site?**
The request reaches Anthropic, or the provider serving that site, with its body. This covers Anthropic hosts that are allowed by default. `code.claude.com/docs` and `claude.com/docs`, for instance, are served by a third-party provider.

**Does the proxy send telemetry?**
The running proxy sends none. It does send a heartbeat about every 30 seconds, containing details such as a random ID and its version.

**What else does the proxy call for itself?**
It uses the Anthropic API to obtain short-lived tokens with its key, to redeem runners' and sessions' credentials for Anthropic tokens, and to fetch the CA certificate for the GitHub relay. The running proxy contacts no other Anthropic address for itself.

**Why do `claude.ai` and `downloads.claude.ai` appear in traffic from the proxy's VM?**
On a VM, the proxy's own Claude Code is installed and updated from those two hosts. On a VM and in Kubernetes, that Claude Code downloads the proxy's binary from the Anthropic API. The proxy's `doctor` command also tests whether `downloads.claude.ai` is reachable.